**My streaming loop finished with no exception, yet Claude's answer stops mid-thought. How can I find out what happened?**

Read the stop reason. A Messages API stream can close without raising any error and still leave the reply incomplete, so a clean exit from the loop isn't enough evidence. In the Anthropic Python SDK, call `stream.get_final_message()` after the `text_stream` loop ends and look at its `stop_reason`:

```python
with client.messages.stream(...) as stream:
    for text in stream.text_stream:
        print(text, end="", flush=True)
    reason = stream.get_final_message().stop_reason
```

The `...` stands for your `model`, `max_tokens`, and `messages` arguments. The value tells you why Claude stopped writing. For example, `end_turn` means Claude finished, while `max_tokens` means the reply hit your length limit and was cut off.